`meeting:write`, `meeting:read` and `user:read` are the three scopes required for a meeting scheduling SaaS that creates and lists Zoom meetings for its users. They are set when the app is configured in Zoom Marketplace, along with an App Type of OAuth and a redirect URL for the app's callback route (for example `https://yourapp.com/oauth/callback`). These settings come from the SaaS OAuth guide in the partner-built Zoom plugin, which Anthropic's knowledge-work-plugins repository hosts under the title "Building a SaaS App with Zoom OAuth Integration".